Steering Claude Opus 5.6 is done with prompts, system prompt instructions and structured outputs, because two older techniques now risk or guarantee a 400 error. Code from Claude Opus 4.6, 4.5 or 4.1 may set sampling parameters, and resetting them to defaults does not make the request safe. Remove `temperature`, `top_p` and `top_k` entirely. Code from Claude Opus 4.5 or 4.1 may also close a request with an assistant message that it started itself. Claude Opus 5.6 rejects that pattern, known as prefill.